Not every error from a Claude Code LLM gateway test means the connection is broken. If you send the direct one-token request, for example with the model `claude-sonnet-4-6`, and the gateway replies that it doesn't know that model, authentication has already succeeded: the model name is rejected only after the credential is accepted. So both the base URL and the credential are good. The other successful outcome is a response that contains a `content` field, which shows the gateway answered and accepted the credential.